**Mock interview: "You'll be building our Claude agent in Rust"**

*Interviewer:* We want an agent that calls tools through the Claude API. What would you take from Anthropic's Rust SDK, and what would you write yourself?

*Candidate:* I'd write the tool-use loop by hand, since the Rust SDK has no tool runner. It has no MCP helpers either, so for an MCP server I'd use the MCP connector or declare that server's tools as ours.

*Interviewer:* And if Claude refuses a request?

*Candidate:* There's no refusal fallback middleware in Rust. Server-side `fallbacks` covers it where the platform offers that feature. Elsewhere, I'd retry on the fallback model in our code.

*Interviewer:* How does the history grow between turns?

*Candidate:* With `add_message` on the request params. It takes the message that Claude returned as well as a fresh user turn:

```rust
let params = params
    .add_message(message)
    .add_message(MessageParam::user("Now check the second order."));
```

I'd guard it, though. A reply that is empty, refused or cut off in a tool call stays out of the history.

*Interviewer:* You found a tutorial written for `anthropic` 0.0.x. Useful?

*Candidate:* No. Those versions are a community crate with another interface; the official SDK's first release is 0.1.0. Even official material can age, because the SDK is in beta and a minor release such as 0.2 may alter the interface.

*Interviewer:* So where do you check?

*Candidate:* In the copy that Cargo installed, under `~/.cargo/registry/src/`. It has `api.md` with the full method list and `examples/` with whole programs.